Truncated lists from the Claude Admin API, the API for managing an Anthropic organization, have a common cause in three SDKs: the code read the result with a call that exposes one page only. To get everything in Rust, use `.auto_pager()` where the code had `.await`. The Ruby fix is `.auto_paging_each` in place of `.data`. For PHP, swap `->getItems()` for `->pagingEachItem()`, and check that the installed PHP SDK is version 0.55.0 or later, since that method needs it.